Every night, a craft brewery's agent reconciles tank readings with production records. It is built on Claude Managed Agents and runs its scripts in a sandbox that the brewery hosts. The engineer wants one view showing what the agent did on each turn and which script it ran.

That view needs both kinds of OpenTelemetry tracing, because they divide Managed Agents work this way:

| Item | SDK tracing (Anthropic SDK) | API tracing (Claude API) |
| --- | --- | --- |
| Sessions API requests | Yes | Yes |
| Managed Agents turns | No | Yes |
| Tools in a self-hosted sandbox | Yes | No |

With only SDK tracing, the turns are missing. With only API tracing, the sandbox tools are missing. The engineer registers a tracer provider in code and has someone with the Admin permission add a destination in the Claude Console or with the Admin API.